Which parts of a code change should a coordinating agent delegate, and which should it keep? One answer in Claude Managed Agents (beta) delegates review and testing: three reviewers and a test writer run in parallel once the change is made, and the test writer runs again after fixes. Everything else stays with the coordinator, namely the initial edit, merging and de-duplicating findings, checking each finding against the code before acting, the fixes, design decisions and the final summary. This division of labor is the engineering-lead pattern.